Relevant, diverse and structured are the three qualities of good few-shot examples, the samples placed in a prompt to guide current Claude models, including Claude 4.6 and later models and Claude Haiku 4.5. Relevant examples closely mirror the real use case. Diverse examples cover edge cases. Structured examples are each wrapped in an `<example>` tag, with several grouped under `<examples>`, so that Claude can tell them apart from instructions.

```xml
<examples>
  <example>{{TYPICAL_CASE}}</example>
  <example>{{EDGE_CASE}}</example>
</examples>
```